**Method chains, arrows and capitals: reaching Claude Tag from each SDK**

Java and Rust get to the beta Claude Tag API (Claude Enterprise organizations only) through chained calls, PHP through arrows, and C# and Go through capitalized names:

```text
client.beta().organization().claudeTag()    Java
client.beta().organization().claude_tag()   Rust
$client->beta->organization->claudeTag      PHP
client.Beta.Organization.ClaudeTag          C# and Go
client.beta.organization.claudeTag          TypeScript
```

Whichever form applies, the developer doesn't write the `anthropic-version` or `anthropic-beta` header, because the SDK sends both. The `ant` CLI does the same under `ant beta:organization:claude-tag`. All these spellings are variants of one SDK namespace, `client.beta.organization.claude_tag`.